**Re-enabling LSP plugin recommendations in Claude Code**

*Chose "Disable all LSP recommendations" months ago. How do I undo it?*

Open `~/.claude.json`, which is Claude Code's own configuration file, and delete these two keys:

```
lspRecommendationDisabled
lspRecommendationIgnoredCount
```

The same fix covers both ways the **LSP plugin recommendation** dialog gets switched off: choosing **Disable all LSP recommendations**, or ignoring the dialog five times. With the keys removed, Claude Code can again offer to install a code intelligence plugin when a language server binary is on your `PATH` and the plugin that uses it is missing.

A plugin you rejected with **Never for this plugin** is tracked separately, in the `lspRecommendationNeverPlugins` list in that file.